Which permission does a read-only event ticker need? The developer wiring one into an e-scooter company's operations screen was about to request every permission on offer, just to be safe.

One scope is enough. The ticker's data is the Activity Feed of the Compliance API, a list of the organization's Claude activity events served at `GET /v1/compliance/activities`. The scope that opens it is `read:compliance_activities`, and any key carrying that scope can make the call.

```bash
curl --fail-with-body -sS \
  "https://api.anthropic.com/v1/compliance/activities?limit=1" \
  -H "x-api-key: $ANTHROPIC_COMPLIANCE_ACCESS_KEY" \
  -H "anthropic-version: 2026-10-21"
```

This form applies to organizations that hold a Compliance Access Key or an Admin API key. Claude Platform on AWS and Claude Models on Google Cloud (Anthropic managed) organizations read the feed with their platform's credentials instead.